**"refused the credentials it was sent (HTTP 401)" in Claude for M365**

This error appears under a connector in the Claude for M365 add-in on third-party platform deployments. It means that the add-in tried to connect to the MCP server without a user sign-in and the server answered `401`. The fix depends on where the server was configured: check the entry's `headers` for a server in `mcp_servers`, or the entries under "Headers" for a server from the Enterprise Admin Console. In either case, the admin can instead have users sign in with OAuth.